**Q: Halfway through a long MCP task my server needs to ask the client something. What do I have to do to the task?**

SEP-1686 (Tasks), the Model Context Protocol proposal created 2025-10-20, requires two things. When a receiver (here, your server, which is executing the task) sends a request associated with the task, such as an elicitation or sampling request, it MUST move the task to the `input_required` status. It MUST also include the `modelcontextprotocol.io/related-task` metadata in that request to tie it to the task:

```json
"_meta": {
  "modelcontextprotocol.io/related-task": {
    "taskId": "786512e2-9e0d-44bd-8f29-789f320fe840"
  }
}
```

Both requirements come from the experimental tasks feature of the `2025-11-25` specification. SEP-1686 is kept as a historical record of that design, and changes made after finalization are not reflected in it.